**Getting NDA reviews in one format across a team**

When several reviewers each handle their own NDAs, they can get reviews in a common format by running one process. In Claude, the person who built that process saves it as a skill, for example `nda-first-review`, and shares it with the group. Two conditions apply: the organization is on a Team or Enterprise plan, and skill sharing hasn't been turned off for it.